To find out whether a recipe-and-meal-planning chatbot loses reasoning in long chats, an engineer opens a pull request that adds a measurement setting to the live request builder. The app runs on Claude Haiku 5.5 through the Claude API.

The setting is `drop_block`, and the pull request puts it in the wrong place for this purpose. With preserved thinking, the API verifies each replayed `thinking` block against the system prompt, tools and messages that preceded it; under `drop_block`, reasoning after an edit point is dropped, whereas under `error` the request fails. For eval measurement in the three-arm protocol, `drop_block` is set in the eval runner's configuration, never in production code. The engineer closes the pull request and moves the setting there. Arm 2 then exercises the same harness that production uses, and Arm 3 repeats the run with `drop_block` after the history-editing fixes.